Getting no more than 25 results from a Claude API list in the shell requires a cap on the total, not a smaller page. The Anthropic CLI (`ant`) paginates list endpoints automatically, and `--limit` only tells the server how big each page is. The flag that bounds the whole result set is the global `--max-items`. The `explore` TUI disregards that cap on lists, so name a format such as `jsonl`.

```sh
ant beta:sessions:events list --session-id session_01... --max-items 25 --format jsonl
```